**Q: I heard Claude Code Action can run on a timer with no pull request involved, and that you can still start the same job by hand. True?**

True on both counts. The "Scheduled Repository Maintenance" workflow in the solutions guide of `anthropics/claude-code-action` is built for regular automated maintenance tasks and has two triggers. A `schedule:` trigger with the cron expression `"0 0 * * 0"` runs it every Sunday at midnight, and `workflow_dispatch:` gives the option of triggering it manually.

```yaml
name: Weekly Maintenance
on:
  schedule:
    - cron: "0 0 * * 0" # Every Sunday at midnight
  workflow_dispatch: # Manual trigger option
```

According to the guide, the expected output is a weekly maintenance report in the form of a GitHub issue.